**Just need a working curl for listing a plugin's shares.**

This calls List Plugin Shares in the Claude Plugins API:

```bash
curl https://api.anthropic.com/v1/organizations/plugins/$PLUGIN_ID/shares \
    -H 'anthropic-version: 2026-10-21' \
    -H "Authorization: Bearer $ANTHROPIC_API_KEY"
```

Set `PLUGIN_ID` to the `plugin_`-prefixed ID of a member-owned Plugin. Set `ANTHROPIC_API_KEY` to an Admin API key with `read:plugins` or `read:org_audit`, or to a Compliance Access Key with `read:compliance_org_data`, which works only while the Compliance API is enabled. Keep the `anthropic-version` header, because this request sends no `anthropic-beta` header and must then include the version. The endpoint serves Claude Enterprise organizations only, not Claude Console organizations or those with HIPAA readiness enabled.